In sprint planning, a team behind a used-textbook marketplace assigns two weeks to "build the program that fetches agent jobs and runs them on our server." Whether that ticket is needed depends on the platform.

That program is an environment worker for Claude Managed Agents self-hosted sandboxes (beta): it claims sessions from a `self_hosted` environment's queue and runs tool calls locally. On the Claude API, it already exists. The `ant` CLI includes one, started with `ant beta:worker poll`, and the Python, TypeScript and Go SDKs ship prebuilt workers too. Teams that use a sandbox provider can follow that provider's own platform guide; Cloudflare, Daytona and Modal are among those that publish one.

The ticket stays if the team uses Claude Models on Google Cloud (Anthropic managed). There you write your own worker, which calls the Environments Work endpoints.